**I'd like to try a Claude API feature that's still in beta from Rust. Do I keep using `client.messages()` with my usual types?**

Switch to the beta path instead. With the Anthropic Rust SDK (itself a beta release), three things change: you call through `client.beta()`, you use the types in `anthropic::types::beta`, such as `BetaMessageParam`, and you name the beta you want with `add_beta()` on the params builder.

```rust
let question = BetaMessageParam::user("Hello, Claude");
let params = MessageCreateParams::builder()
    .model(Model::ClaudeOpus5_6)
    .max_tokens(1024)
    .messages([question])
    .add_beta(AnthropicBeta::ContextManagement2025_06_27)
    .build();
let message = client.beta().messages().create(params).await?;
```

This example opts in to the beta identified by `AnthropicBeta::ContextManagement2025_06_27`. For a different feature, pass its `AnthropicBeta` value in the same position.